Tracing an aggregate in the Claude API skill's hillclimb `report.html` back to its origin starts with one question: does any example have that metric in its `scores`? If so, the figure was calculated at render time from the per-example repetitions, which the v2 state schema stores in `examples[].results`. Only when no example scores the metric does the figure come from the variant itself, through the fallback field `variants[].metrics`.